**Lab exercise: put two prompts in one Claude batch with the Java SDK**

*Task.* Using the Message Batches API, which runs Messages API requests asynchronously, submit one request for a haiku about rain and another for a limerick about snow. Print the batch's ID and status. Assume that `client` is an initialized Java SDK client.

*Solution.*

```java
import com.anthropic.models.messages.batches.BatchCreateParams;
import com.anthropic.models.messages.batches.MessageBatch;

MessageBatch batch = client.messages().batches().create(BatchCreateParams.builder()
    .addRequest(BatchCreateParams.Request.builder()
        .customId("haiku-rain")
        .params(BatchCreateParams.Request.Params.builder()
            .model("claude-opus-5-6")
            .maxTokens(16000L)
            .addUserMessage("Write a haiku about rain")
            .build())
        .build())
    .addRequest(BatchCreateParams.Request.builder()
        .customId("limerick-snow")
        .params(BatchCreateParams.Request.Params.builder()
            .model("claude-opus-5-6")
            .maxTokens(16000L)
            .addUserMessage("Write a limerick about snow")
            .build())
        .build())
    .build());

System.out.println(batch.id() + " " + batch.processingStatus());
```

*What to notice.*

1. Three builders nest inside one another: `BatchCreateParams` for the batch, `BatchCreateParams.Request` for one entry, and `BatchCreateParams.Request.Params` for that entry's model, token limit and messages. Both imports come from `com.anthropic.models.messages.batches`.
2. The innermost builder must be `Request.Params`. A `MessageCreateParams` is not accepted by `.params(...)`, although the two builders share `.model()`, `.maxTokens()`, `.addUserMessage()` and `.addTool()`.
3. The custom IDs matter even with only two entries. The limerick may be returned ahead of the haiku, since batch results arrive in any order, and `customId()` on each result tells them apart where position cannot.

*Extension.* Give one request a tool with `.addTool()`. Tools work in batches, as do vision, caching and most other Messages API features. Async tools are the exception: a batch request may use neither the wait tool nor `status` on a `tool_result`. Leave out `stream`, `speed`, `fallbacks` and `max_tokens: 0` as well, because a batch request can't set them even when the builder offers a method.